**I'm writing up our Claude Tag network controls. Is there a list of requests that a Bundle's allow and block entries never touch?**

Yes. Domain entries, the allow and block rules that you manage with the Claude Tag API (beta, Claude Enterprise only), cover only traffic through Agent Proxy. In an environment that Anthropic hosts, requests such as these are controlled elsewhere:

- Web search has no network setting, because it runs on Anthropic's servers.
- GitHub API requests and Git operations depend on the repositories that Claude can use.
- Plain HTTP requests and some package installs follow the environment's network access setting.
- Pages that Claude opens with its fetch tool follow that same network access setting.

A domain entry neither allows nor blocks any of them.